**Refactoring note: adding header access to a Python wrapper without changing its callers**

A team's `ask()` helper calls the Claude Messages API through the Anthropic Python SDK and returns the reply text with a dict of the response. A new requirement asks it to read HTTP response headers too.

Before:

```python
message = client.messages.create(
    model="claude-opus-5-6",
    max_tokens=1024,
    messages=[{"role": "user", "content": question}],
)
```

After:

```python
def ask(client, question):
    raw = client.messages.with_raw_response.create(
        model="claude-opus-5-6",
        max_tokens=1024,
        messages=[{"role": "user", "content": question}],
    )
    print(raw.headers.get("request-id"))

    message = raw.parse()
    text = next((b.text for b in message.content if b.type == "text"), "")
    return text, message.to_dict()
```

**The call.** Inserting `.with_raw_response` between `messages` and `create` is the SDK's route to raw headers and other response metadata. The `model`, `max_tokens` and `messages` arguments stay as they were, and headers are read with `raw.headers.get(...)`.

**The parse step.** `raw.parse()` hands back the `Message` object that the earlier `client.messages.create()` line returned. Everything below that step therefore runs unmodified.

**The text.** A message's `content` is a list of blocks, each with a `type` such as `thinking` or `text`. Filtering on `b.type == "text"` finds the first text block wherever it sits, and the second argument to `next` supplies an empty string if there is none.

**The dict.** `Message` is a Pydantic model. Callers here want a plain dict, which `to_dict()` provides. A caller that needs JSON would use `message.to_json()` instead.